An engineer at a university is building a dashboard that labels every claude.ai project with a department code. Her plan starts with a call that returns all projects, and she can't find one among the labeling endpoints.

None exists there. The Admin API's project tag endpoints (beta, for eligible Claude Enterprise organizations) handle the tags on claude.ai projects, but they don't list projects. IDs must come from elsewhere, and the place depends on the kind of project.

A project in the new projects experience has an ID beginning with `chan_`, which can be copied from its claude.ai URL. A classic project's ID begins with `claude_proj_` and comes from a CSV export in claude.ai, the Analytics API or the Compliance API. Getting IDs from the Analytics API requires the `read:analytics` scope, and scopes can't be added to an Admin API key later.